Anthropic's Consumer Terms of Service were updated with effect from April 15, 2024, and Anthropic summarized the update as four key changes:

1. Enhanced clarity, through reorganized and simplified text.
2. An updated definition of "Providers".
3. Clarified terms about software updates.
4. Clarified terms about open source software.

These four items are a summary of key changes, and Anthropic encouraged users to read the updated terms in full.